An invoice shows two paid GPU training runs where a machine learning team asked for one. Their agent, on `claude-opus-5-6`, had started the run, and later requested the identical run again.

The team uses async tools on the Claude Messages API: the first call was answered with `"status": "running"`, and the outcome was sent afterwards as a late result with the same `tool_use_id`. In rare cases, Claude calls the same tool again and doesn't use that late result.

The safeguard belongs in the application's tool handler. Wherever a second run would cost money or change something, make a repeat call safe. Before launching, the handler checks whether the same job already exists. If the job is still running, it returns that job. If the job has finished, it returns the stored result. In both cases it doesn't start the work again.